A craft brewery's batch-tracking assistant runs on Claude Sonnet 5.5 and reads fermentation readings through tools. Its Python code swaps the old chat history for the automatic recap, and one day it swapped in nothing at all.

The feature involved is threshold compaction (beta, header `compact-2026-01-12`), in which the Messages API summarizes older context once input tokens reach a trigger. The summary arrives in a `compaction` block. When that block's `content` is `null`, no summary was written. Requests that include `tools` can cause this: Claude Sonnet 5.5, like any model used for compaction, occasionally calls a tool during the internal summarization step instead of summarizing.

Check the block before touching the history:

```python
compaction_block = next(
    (block for block in response.content if block.type == "compaction"), None
)
has_summary = compaction_block is not None and compaction_block.content is not None
```

Replace the history only when `has_summary` is true. Otherwise, continue with the full history.